**`CLAUDE_CODE_GATEWAY_HINT_HEADERS`**

`CLAUDE_CODE_GATEWAY_HINT_HEADERS` controls whether Claude Code (v2.1.273 or later) sends gateway hint headers, the per-request routing facts meant for a gateway or router. Setting it to `1` turns them on for a custom base URL and for other backends, including Amazon Bedrock, Google Cloud's Agent Platform, Microsoft Foundry, and Claude Platform on AWS. Setting it to `0` stops them on every connection. Left unset, only direct connections to the Anthropic API carry them. Administrators can set it in the `env` block of managed settings:

```json
{
  "env": {
    "CLAUDE_CODE_GATEWAY_HINT_HEADERS": "1"
  }
}
```